**Worked example: finding everyone who asked for a feature with Claude Tag**

*The problem.* When a feature launches, sales reps typically tell the customers who requested it. Those requests arrive through Slack or a product feedback hub and can be scattered across months of history. Steph Soderborg of Anthropic's product strategy and operations team wanted them consolidated for an upcoming feature so she could notify each rep who had asked on a customer's behalf. Anthropic reported the case on August 28, 2026.

*The request.* She used Claude Tag, which brings Claude into Slack, and gave it the search targets, a one-sentence definition of a match, and a pasted example of the output she wanted, which was a seven-entry list from a previous launch. Her prompt as published read:

> @Claude We are about to GA [a new feature]. Can you search Slack ... find me anyone who has asked for this functionality for their customer ... include their Slack handle and team, the account that asked for this, and link the ask from Slack.

*The work.* Claude ran about 20 search variants across several channels and the wider workspace. The product-feedback hub blocked its direct access, so it surfaced hub items through Slack cross-references. Another internal assistant had posted a first-pass list, which Claude folded in and deduplicated against its own.

*The result.* In about 26 minutes a list of roughly 24 accounts came back, one line per requester, giving Slack handle, team, account, and a link to the original ask.

Soderborg works this way generally: in a private channel with Claude, she sends full instructions up front covering where to search, what counts as a match, and usually an example of the output format.